A high school librarian is preparing a short handout for teachers who use Claude. One teacher asked her, "If the company keeps refreshing it, doesn't it just know everything up to today?" She wants to answer accurately.

The answer is no. Anthropic is constantly updating Claude's data, yet every Claude model still has its own knowledge cutoff, the date up to which its training data runs. That date belongs to the specific model. Claude Opus 5.6, for example, was trained on data up until October 2026, while Claude Haiku 4.5 stops at July 2025 and Claude Opus 3 at August 2023. Her handout should therefore tell teachers to note which model they are using and match it to its cutoff, because a model may not be aware of what happened after that date.